**Q: riv2025-long-horizon-coding-agent-demo, `deploy-infrastructure.yml`: just the region to change?**

Yes, as far as the repository's own audit could tell. LEARNINGS.md in Anthropic's archived riv2025-long-horizon-coding-agent-demo repository reviewed the GitHub Actions workflow files for values that break a new deployment, and in `deploy-infrastructure.yml` it found only one: the top-level `AWS_REGION: us-east-1`, marked must-fix. The recommended replacement reads the region from a repository variable:

```yaml
AWS_REGION: ${{ vars.AWS_REGION }}
```

The rest of the configuration, such as bucket names and role ARNs, appeared to use `${{ vars.* }}` repository variables or `${{ secrets.* }}` secrets correctly. LEARNINGS.md phrases that last finding as "appears to", so it is the audit's impression rather than a guarantee.